# Questions and Answers on Repeat DPA Reviews with `/privacy-legal:dpa-review`

**What is this command?**
It invokes the dpa-review skill in the privacy-legal plugin, published by Anthropic in anthropics/claude-for-legal. The skill reviews a Data Processing Agreement (DPA) against a team's playbook.

**How is an agreement handed to it?**
A file, a Drive link or pasted text all work. With a file, the call looks like this:

```
/privacy-legal:dpa-review customer-dpa.pdf
```

**Which requests is it meant for?**
According to its description, the skill applies when someone attaches a DPA or says "is this DPA okay", "customer sent their DPA", "review this DPA" or "check this data processing addendum".

**The same counterparty was reviewed before. Does that history count?**
Yes. The skill instructs Claude to look for earlier `dpa-review` outputs on that counterparty, because they established what was acceptable, what was flagged and what was settled. In the skill's words, "A fresh review that silently contradicts the earlier one erodes trust in the work product."

**What happens when earlier work is found?**
It gets cited in the new review. For a prior `use-case-triage` result, which is a risk rating with conditions, the citation gives the date and the risk level. The review then states whether it is consistent with that finding or departs from it.

**Can the new review reach a different conclusion?**
It can, provided the reason is written down. The skill's template names new facts, a different scope, or a contract term that changed the picture as the kinds of reason a departure may rest on.